The Connect workload wizard is the guided setup for Workload Identity Federation in the Claude Console, opened from the Workload identity page at `platform.claude.com/keys/workload-identity`. In a single flow it creates the three resources that federation needs: the issuer (the registered OIDC identity provider), the service account (a non-human identity in the organization), and the federation rule that binds them. It then verifies the connection end to end. The Admin API offers programmatic management of the same resources.